**My SubagentStop hook fires in Claude Code even when I never asked for a subagent, and sometimes `agent_type` is blank. What's going on?**

Claude Code runs internal agents for some of its own features, including prompt suggestions and `/btw` side questions, and `SubagentStop` fires when one of those finishes as well.

For these events, `agent_type` reports the agent name that the session itself runs as, such as one you set with `--agent` or the `agent` setting. When the session runs without an agent name, the field is an empty string, which explains your blanks. In a session started with `--agent`, an event carrying that name may come from an internal agent.